**Creating and tearing down the Zoom Video SDK client in React**

A React component that owns a Zoom Video SDK client has to set it up on mount and dispose of it on cleanup. In the session join pattern of the partner-built Zoom plugin (anthropics/knowledge-work-plugins), a single effect with `[]` as its dependency array does both jobs. On mount it calls `ZoomVideo.createClient()`, awaits `zmClient.init('en-US', 'Global', { patchJsMedia: true })` and stores the client in state. The disposal is done by the function that the effect returns, which calls `ZoomVideo.destroyClient()`.

```typescript
return () => {
  ZoomVideo.destroyClient();
};
```